A freelance developer has built a research assistant for a market analyst. It works on a task for a long stretch and calls many tools, and the material the model has to carry along keeps piling up. He wonders which features of the Claude Platform he should study to stop that growth.

One Code with Claude session, "Getting more out of the Claude Platform," named three: tool search, programmatic tool calling and compaction. It presented them as ways to keep context lean for long-running agents, which is the kind of agent he is running. Context here means everything the model is working with at a given moment, and managing it was one of the session's three stated goals, alongside cutting cost and boosting intelligence.

Since the session taught these capabilities through live demos, his next step is to open its page on claude.com and watch the recording.